Two kinds of material appear in Anthropic's content moderation guide: techniques and best practices. Both concern using Claude for moderation work, and the guide's scope takes in content filtering as well as general content moderation. It is one of five in-depth production guides that teach developers how to build common use cases with Claude.